**`mcp-review@anthropic.com` for connector removal**

`mcp-review@anthropic.com` is the address a developer emails to remove a connector from the Claude directory. Connectors and plugins follow different routes here. A connector's delisting is requested by email, whereas a plugin is delisted inside the developer portal at claude.ai/directory/manage by selecting **Delist plugin** from the plugin's menu or its **Settings** tab.